**Scheduled tasks and Auto mode**

A scheduled task in Claude Desktop on third-party (3P) keeps its stored mode, such as **Auto**. If the task runs on a model that doesn't support Auto mode, Claude Code can't run Auto mode for it, and the run switches to **Manual**. Because the stored mode stays the same, the switch to **Manual** happens again on each run with that model.